**Timeline: how Claude chat and Claude Cowork became one Claude**

**September, before the Enterprise launch.** Chat and Cowork first came together for subscribers on Pro and Max plans.

**October 23, 2026.** Anthropic announced that the same unified Claude experience was generally available for Claude Enterprise plans. The launch brought a new admin setting called Efficient mode, which keeps the unified experience on Sonnet and Haiku models. Enterprise pricing did not change its basis and stayed usage-based. Anthropic gave two comparisons for usage billing at this time. It put Claude Opus 5.5 at 40% less to run than Claude Opus 5 on typical workloads. For most work, it said, Claude Sonnet 5.5 costs up to 30% less than Claude Sonnet 5.

**October 30, 2026.** This date matters for reading the announcement's plan names. According to an editor's note, mentions of Max from before October 30, 2026 include what are now the Max and Ultra plans, so the September reference to Max covers both.

**December 15, 2026.** Anthropic updated the announcement to say that two more kinds of Claude Enterprise organization could now use the unified experience: those with customer-managed encryption keys (CMEK) and those with a HIPAA-ready configuration. For CMEK organizations, an Owner could turn it on that day. HIPAA-ready organizations follow a two-step order, in which the Primary Owner first applies the unified HIPAA configuration and an Owner then turns the experience on.